Four keys, `server.addr`, `store.backend`, `logging.format`, and `logging.level`, describe the basic behavior of a self-hosted Claude Managed Agents server: where it listens, where its data lives, and how it logs. Written out in the YAML settings file, their defaults look like this:

```yaml
server:
  addr: 127.0.0.1:8400
store:
  backend: memory
logging:
  format: text
  level: info
```

The `memory` backend needs the most care, because a restart erases everything it holds. Each default applies only when neither the settings file nor an environment variable supplies a value.